A sports statistics site installed Anthropic's checker for its access records long ago. Its developer has heard that newer log entries use a different layout and wonders whether the old binary understands them.

The tool is `axt-verify`, Anthropic's open-source verifier for the Access Transparency transparency log, which is in beta. Each event in the log becomes a leaf: one version byte followed by canonical JSON of that version's fields. To verify an event, `axt-verify` rebuilds its leaf, and a release can do that only for leaf versions already defined when the release came out.

| Leaf version | Releases that rebuild it |
| --- | --- |
| `0x01` | Every release |
| `0x02` | `v0.2.0` and later |

A binary older than `v0.2.0` therefore handles only `0x01` leaves, and the sports site needs `v0.2.0` or later to verify `0x02` leaves.